**Can our account rep backdate a discount if we start testing Claude Models on Google Cloud (Anthropic managed) today and sort out the paperwork next month?**

No. A discount can't be applied to usage that has already happened, so whatever you run during that month would stay outside it. Customers who already hold a discount should reach out to their account representative before touching any setup step, and that includes the first one, subscribing in Google Cloud Marketplace. Either representative is a valid starting point: the one at Anthropic or the one at Google Cloud. Hold the testing until that conversation has taken place.